**Q: I want to mark a PagerDuty incident as P1 via the API. What value goes in the priority field? Also, where do tags live?**

Call `GET /priorities` first. It returns the account's priority levels (P1–P5), and the `id` it returns for a level is what goes into the incident's priority reference, according to the pagerduty-api skill in Anthropic's claude-tag-plugins repository:

```json
"priority":{"id":"<id from GET /priorities>","type":"priority_reference"}
```

Tags are account-wide and are handled with `GET` and `POST` on `/tags`. To see which tags are on one object, use `GET /{entity_type}/{id}/tags`, which works for a user, a team or an escalation policy.